Market size and growth, the competitive landscape, secular trends or tailwinds and the regulatory environment share 1 page of an investment committee memo, under the heading Industry & Market. The target's own profile gets 1-2 pages just before it, headed Company Overview: what the business is, its products/services, its customer base and go-to-market, its competitive positioning and its management team. Both page allowances come from the memo format of the ic-memo skill in Anthropic's anthropics/financial-services repository.